A nonprofit's grant-writing assistant, built in Ruby on the Claude API, stores only the failure's name in its job table. The volunteer maintaining it finds two names there, `permission_error` and `billing_error`, and needs to know which HTTP response each one stands for before deciding whom to contact.

These names are Claude API error type strings, read in the Ruby SDK from `.type` on an `Anthropic::Errors::APIStatusError`. `"permission_error"` is a 403: the request is not allowed for the credential that sent it. `"billing_error"` is a 402: there is a billing or payment problem. Neither one is retryable, so the jobs should not be requeued automatically. The 402 rows go to the treasurer who handles payment, and the 403 rows go to whoever manages the credential. Branching on the type name keeps those two routes apart without storing the status number.